**Some of my deployment runs have `session_id: null`. Did the data get lost?**

Nothing was lost: those triggers never produced a session. In Claude Managed Agents (beta, `managed-agents-2026-04-01`), a deployment run records one trigger attempt of a scheduled deployment. A failed run has `session_id: null` and an `error` whose `type` says why session creation was rejected:

```json
{
  "session_id": null,
  "error": { "type": "environment_archived_error", "message": "environment `env_01abc` is archived" }
}
```

A successful run carries the `session_id` of the session it created. Take that ID and follow the session as you would any other, through its event stream or through webhooks.